**Q: I read that a beta header unlocks 300k output tokens. Will it work with Claude Opus 5.6?**

Claude Opus 5.6 is not among the models listed for it. The `output-300k-2026-03-24` beta header applies to the Message Batches API, where it allows up to 300k output tokens on Claude Opus 5.5, Claude Opus 5, Claude Sonnet 5.5, Claude Sonnet 5, Claude Haiku 5.5, Claude Opus 4.8, Claude Opus 4.7, Claude Opus 4.6 and Claude Sonnet 4.6. Of the four latest models, only Haiku 5.5 appears in that list.

On the synchronous Messages API, the max output is 128K tokens for Claude Fable 5.2, Claude Opus 5.6, Claude Sonnet 5.6 and Claude Haiku 5.5 alike.